**Job that edits groups needs to list them first. Is `write:rbac_groups` enough?**

No. On an Enterprise Admin API key for Claude Enterprise, write and delete scopes leave out the read endpoints, so a job that both looks at a resource and changes it needs the read scope selected as well. For your job, that means `read:rbac_groups` to read groups and their members, plus `write:rbac_groups` to change them. The Plugins API follows the same rule: pair `read:plugins` with `write:plugins`. Exactly one scope breaks the pattern. `write:ip_allowlist` lets a key both read and replace the organization's IP allowlist, whose endpoints are in beta.